**Briefing: the Claude Team plan for scientists**

On Aug 27, 2026, Anthropic announced a new Claude Team plan for scientists in a changelog entry titled "10,000 free or discounted Claude seats for scientists." The plan is aimed at people who run labs, and it lets them put Claude in front of their whole research team. The entry listed Claude as the product and Team as the account type.

*Scale and duration.* Anthropic said it was opening 10,000 seats for one year.

*Pricing.* Verified labs can get two kinds of seat during that year. Standard seats are free. Premium seats cost $15 per month and come with 5x usage limits. The phrase "free or discounted" in the title covers these two tiers: the Standard seats at no charge and the Premium seats at $15.

*Eligibility.* The person who qualifies must be a principal investigator, or hold an equivalent role, at an academic or nonprofit research institution. Both conditions apply together: the role and the type of institution.

*Sequence.* Verification comes first. After the principal investigator or equivalent has been verified, that person can add the researchers who work in their lab.